Kenji, a game developer at a two-person studio, has been using Claude from his workstation's command line to work on gameplay scripts. He has come to think of that one shell window as the only place this kind of help exists, and he asks his partner whether there is an option that isn't the local terminal.

There is. Claude Code, Anthropic's product for writing, reviewing, and shipping code with Claude, is best described as a terminal tool, but it can also be used in the cloud. Kenji therefore has two places to use the same product: the terminal he knows and the cloud. The Claude Help Center covers the second one in the article "Use Claude Code in the cloud," found in its Claude Code collection.